The error log of a dental supply distributor's seat-planning tool shows only `Group not found.`, and the developer cannot tell which of forty lookups failed.

The Claude Compliance API's role and group 404s are generic: `Role not found.` and `Group not found.` Only the organization message names the ID, the `org_uuid`. The tool should log the path ID it sent beside each `not_found_error`.

All three responses mean the same thing. The `org_uuid`, `role_id` or `group_id` in the path either does not exist or no longer sits in a tree the calling key can read. Roles and groups can be deleted, and an organization can be unlinked from the parent tree. To find out what happened, compare the ID with the matching list endpoint, then look through recent organization, role or group activities in the Activity Feed.